**A count that covers half-written output**

The block Claude left unfinished at a pause is part of the total when a developer counts tokens for a paused turn, so the figure isn't limited to completed blocks. Running that count also doesn't spend the resumption token, which still works for continuing the turn. Both behaviors come from passing `resumption` to the Claude API's token counting endpoint under the Resumable Messages beta:

```json
"resumption": { "type": "enabled", "token": "Er0BCkYIBxgC..." }
```